Rafael tries to remove a code formatting plugin from Claude Code, and the removal stops with a message that begins `"formatter" was not uninstalled:`. He worries that it's now half removed and that the token he saved in it is gone.

Nothing was lost. During `claude plugin uninstall`, or **Uninstall** in the `/plugin` **Installed** tab, Claude Code takes the plugin's entry out of `enabledPlugins` and then reads that scope's settings files back. If the plugin is still switched on there, or a file that could switch it on can't be read or checked, the uninstall halts. Deleting saved options, secrets, and data while a settings entry might turn the plugin back on would lose them, so Claude Code keeps the plugin installed and deletes nothing it saved. Rafael can follow the message's last sentence and then uninstall again.